An investment analyst looks after complicated portfolios for wealthy families. She has started working in an AI tool and would like deep portfolio analysis available there too.

Addepar's statement on Anthropic's Claude for Financial Advisors page is relevant to her. Addepar said that its collaboration with Anthropic brings its understanding of sophisticated investment portfolios into Claude, giving Addepar's clients access to its portfolio intelligence "wherever they work."

Addepar supported the claim with its scale. It said it has built the data and intelligence foundation that the world's leading investment professionals rely on to manage nearly $10 trillion in assets, with governance, rigor and controls built natively into its platform. The figure and the description are Addepar's own. If the analyst's firm is an Addepar client, the collaboration is meant to bring that portfolio intelligence to her in Claude.